**Key scope in the Claude Console**

Scope is a choice made for each personal key (acting as you) or service account key (acting as a service account), the key types that the Claude Console added on August 27, 2026. The options are a single workspace or the organization. With organization scope, the key works on admin endpoints and in any workspace where its account is a member and can use the API. These key types also made it easier for organization admins to track usage for each account and ensure that key usage is legitimate.